The ask callback of the Anthropic Sandbox Runtime, which decides on hosts that no network rule settled, allows a connection only when it resolves to exactly `true`. Resolving to `false` denies, and the violation line gives the generic reason `user denied`. Apart from the `{ allow: false, reason: '...' }` form, every other answer denies with that generic reason, whether truthy or not. This includes `{ allow: true, reason: '...' }`, whose reason is not reported.